`Pattern`, `Site (file:line)`, `Traffic class` and `Deliberate?` are the first four columns of the causes table in a preserved-thinking migration report. The report examines a Claude API integration for edits to earlier turns that invalidate `thinking` blocks on models like Claude Fable 5.1. For every cause, these columns give the kind of edit, its location in the code as a file and line number, the traffic class it affects, and whether the edit is made on purpose.